**Letting Claude call tools from your own MCP client (Python)**

A Python application that holds its own Model Context Protocol (MCP) session can hand the server's tools to Claude without writing conversion or execution code. First it asks the session for its tools with `list_tools()`. Each entry is then wrapped for the Claude API and given to the beta tool runner on an `AsyncAnthropic()` client, which executes tool calls itself. The wrapper is `async_mcp_tool`, from the Anthropic SDK module `anthropic.lib.tools.mcp`.

```python
from anthropic.lib.tools.mcp import async_mcp_tool

# client: AsyncAnthropic(); mcp_client: initialized ClientSession
tools_result = await mcp_client.list_tools()
tools = [async_mcp_tool(tool, mcp_client) for tool in tools_result.tools]

runner = client.beta.messages.tool_runner(
    model="claude-opus-5-6",
    max_tokens=1024,
    messages=[{"role": "user", "content": "What tools do you have available?"}],
    tools=tools,
)
print(await runner.until_done())  # the final message
```